**The standard model picker in the Code tab**

The standard model picker became the Code tab's picker in third-party (3P) deployments of Claude Desktop with v2.110.0, released on 2026-09-15. With the switch, effort appeared as its own control, placed beside the model name. The change shipped in the same release as new effort and default-model settings for administrators, such as `defaultModelEffort`.